**`raw.githubusercontent.com` in Claude Code**

`raw.githubusercontent.com` hosts the changelog feed behind Claude Code's `/release-notes` command. Interactive sessions also fetch the feed in the background at startup, but only when the cached changelog doesn't yet cover the version that is running. The first start after an update is a typical case. Non-interactive sessions and cloud sessions never fetch the feed.